**The `tools` argument across text editor turns (Python SDK)**

The `tools` argument of `client.messages.create` declares which tools Claude is given in a Messages API request. In an example multi-turn exchange where `claude-opus-5-6` fixes a syntax error with the text editor tool, the argument appears in the opening request and again, unchanged, in each follow-up that returns a tool result:

```python
client = anthropic.Anthropic()

response = client.messages.create(
    model="claude-opus-5-6",
    max_tokens=1024,
    tools=[{"type": "text_editor_20250728", "name": "str_replace_based_edit_tool"}],
    messages=[
        # Previous messages, the assistant tool_use turn, the user tool_result
    ],
)
```

The definition consists of the tool's `type` and its `name`.